**Test plan: read paths of a client for Claude Managed Agents memory stores**

This plan covers a small HTTP wrapper around the beta memory API of Claude Managed Agents. A memory store is persistent, workspace-scoped memory, and a memory is one text document inside it. Every request sends `anthropic-beta: agent-memory-2026-07-22` and omits `managed-agents-2026-04-01`, because the two headers together return a 400.

**Fixture.** Create a store with `POST /v1/memory_stores` (CreateMemoryStore), passing `name`, `description` and `metadata`. Add a few memories at paths of different depths.

**Case 1: store listing.** Call `GET /v1/memory_stores` (ListMemoryStores). Confirm that the wrapper forwards `include_archived` and both date bounds, `created_at_gte` and `created_at_lte`.

**Case 2: narrowed browsing.** Call ListMemories with its two filters, `path_prefix` and `depth`:

```http
GET /v1/memory_stores/{memory_store_id}/memories?path_prefix=/trails/&depth=1
```

The response can contain `Memory` items and `MemoryPrefix` items. The wrapper passes only if it processes each type without error.

**Case 3: the `view` switch.** Repeat the listing once with `view` set to `"basic"` and once with `"full"`. This parameter governs whether `content` is populated, so the wrapper should pass it explicitly whenever a caller needs the text of listed memories.

**Case 4: single read.** Call `GET /v1/memory_stores/{memory_store_id}/memories/{memory_id}` (GetMemory, SDK method `retrieve`) with no `view` argument. Assert that `content` is present, since this operation defaults to `view="full"`.